An operations lead at a wealth management firm has drafted two pages of instructions for Claude covering a long month-end job. Reading them back, he sees that the stages run together in paragraphs and that the overall order only becomes clear near the end.

The workflow patterns reference of the skill-creator skill, part of the financial-analysis plugin in Anthropic's anthropics/financial-services repository, addresses this under the name sequential workflows. For complex tasks, it advises breaking operations into clear, sequential steps. It adds that it is "often helpful to give Claude an overview of the process towards the beginning of SKILL.md", the file in which the skill is written. Following that advice, the lead would split his paragraphs into separate steps in order and put a short numbered outline of the whole job near the top of SKILL.md.